Priyanka leads a data platform team and has asked three engineers to turn their favourite Claude Code prompts into reusable shortcuts. Each has started differently, and she wants one order of work to hand them.

The command-development skill, part of Anthropic's plugin-dev toolkit, describes a five-step workflow for building a slash command, which is a Markdown prompt file invoked as `/command-name`:

1. Design the command: its purpose, arguments and tools.
2. Create the `.md` file with a basic prompt.
3. Add frontmatter, the YAML settings block at the top.
4. Test the command by invoking it.
5. Refine it.

Decisions about purpose come before any file exists, and settings are added after a basic prompt is written. Refinement is last, following the test. Priyanka can give all three engineers this sequence: design, create, add frontmatter, test, refine.